Three of Anthropic's Claude add-ins left beta together, and a fourth began its public beta in the same announcement. The add-ins that became generally available were the ones for spreadsheets, presentations, and documents: Claude for Excel, Claude for PowerPoint, and Claude for Word. The one that moved into public beta, and was not part of the general availability release, was the email add-in, Claude for Outlook.